**My key can fetch claude.ai chats but gets a 403 on delete**

*Reads work fine with our Compliance Access Key: chats, files, projects, all of it. The moment I try to delete a chat, I get a 403. Is deletion broken?*

Deletion isn't broken. Your key most likely lacks the delete scope. Anthropic's Compliance API splits permissions for claude.ai content by action: `read:compliance_user_data` retrieves chats, files, and projects, and `delete:compliance_user_data` deletes them.

The 403 message confirms it. `Got: [...]` lists the scopes your key carries, and on the delete endpoints `Needed: [...]` lists what the call requires. You can also check the **Scopes** column in the **Keys** section of the API settings page in claude.ai. A primary owner or organization owner can create a Compliance Access Key there with `delete:compliance_user_data` selected.